The Ruby LSP plugin for Claude Code has analysis features that surface two kinds of problems inline: syntax errors and linting violations. A linting violation is code that a linter, a tool that checks code against rules, has flagged. The plugin integrates the Ruby Language Server into Claude Code and supports `.rb`, `.rake`, `.gemspec`, `.ru` and `.erb` files.